All outbound traffic at a ticketing company passes through an in-house proxy, and the proxy forwards only the beta values on its allow-list. A developer is about to ship an agent that greps server logs and edits config files after on-sale days, and the proxy's owner asks which value to add.

The answer is `managed-agents-2026-04-01`. The agent relies on the agent toolset in Claude Managed Agents, the built-in tools such as `grep`, `edit` and `bash`, and that toolset requires this beta header. A beta header gives access to experimental features before they join the standard API. Since the toolset is in beta on every model, the requirement stays whichever model the agent uses. The developer should not confuse the header with `agent_toolset_20260401`, a similar-looking name that goes in the agent configuration to enable the full toolset when the agent is created.